**Variable names and values stay out of environment update records**

No variable name or value is written to the Claude Compliance API activity feed when an environment's variables are edited. The feed gives five numbers instead: the total before (`previous_num_keys`), the total after (`current_num_keys`), how many were added (`num_added_keys`), how many were removed (`num_removed_keys`), and how many had their value changed (`num_changed_keys`). They form the `EnvironmentVariables` object, the `updates` entry with `type` `environment_variables` on an `environment_updated` activity.